Kombai is a plugin listed in the Claude plugin marketplace on claude.com, where it carries the "Anthropic verified" label. Its listing describes what it does in one line: "Design and build user interfaces with the installed Kombai desktop app from Claude Code." The plugin therefore covers both the design and the building of an interface, and it works with the Kombai desktop app, which the listing describes as installed.